Kenji runs a bike shop and wants his script to learn which columns his inventory table has, but fetching the table shows no columns at all. The notion-api skill in anthropics/claude-tag-plugins, written for `Notion-Version: 2025-09-03`, explains why: a database is a container, and each of its data sources owns a schema and rows. `GET /databases/{id}` returns only the container's `title`, `description`, `parent`, `is_inline` and `data_sources: [{id, name}]`, with no schema. Kenji makes two calls:

```
GET /databases/{id}        # take the ID from data_sources[].id
GET /data_sources/{id}     # read the schema
```

The second response contains `title`, `description`, `properties{}`, `parent` (the database) and `database_parent`. His columns are defined in `properties{}`.